`best.round` is a zero-indexed number in `_state.json`, the state file for hill-climbing a Claude-powered app on a fixed eval. The value 0 stands for the baseline, which is the eval run taken before any change. Counting continues from there, so the entry below points to the first changed variant, whose files are in `v1/`:

```json
"best": {"round": 1, "test_score": 0.70}
```